Code that accepts only a fixed list of known values will hold back whatever falls outside the list. For the Activity Feed of the Compliance API, Anthropic asks for the opposite behavior. Take a Security posture activity containing these fields:

```json
{
  "control": "directory_sync_enabled",
  "action": "attested",
  "status": "accepted_risk"
}
```

A handler with no case for `directory_sync_enabled` or `attested` should still let the activity continue onward, just as it should for a `type` it has never seen. This is the check on unrecognized values.